`inferenceBedrockBearerToken` is a string key in the Bedrock settings of Claude Desktop on 3P, shown in the app as "AWS bearer token". It holds a static bearer token for inference and has been supported since version 1.2581.0. The key is not available in the Admin Console. Where a provider supports profile credentials or helper-script credentials, use those in preference to this static token.